A ski-resort concierge bot has three layers in its prompt. Its tools never change, a conditions report is rewritten each morning, and the guest's conversation grows every turn. The developer wants the morning update to leave the unchanging material reusable.

Automatic prompt caching on the Claude API, the top-level `cache_control` field, places exactly one breakpoint, meaning one end point for a cached prefix. This prompt has several stability boundaries, places where slow-changing content gives way to faster-changing content, and those need explicit markers on content blocks. Prompts render as `tools`, then `system`, then `messages`, so a marker on the first system block also covers the tools:

```json
"system": [
  {"type": "text", "text": "<fixed instructions>", "cache_control": {"type": "ephemeral"}},
  {"type": "text", "text": "<daily report>", "cache_control": {"type": "ephemeral"}}
]
```

A third marker goes on the last block of the newest turn, within the limit of 4 breakpoints.